Feature flags and backwards-compatibility shims can be ruled out for Claude Fable 5 in any case where simply changing the code is possible. A developer can likewise tell the model to rely on the guarantees of internal code and frameworks, and to skip fallbacks, error handling and validation for situations that cannot arise. Validation is still wanted where user input or an external API enters the picture. Those points are called system boundaries, and the coding prompt confines validation to them.